**What goes in `project_tag_key_id`?**

*New to the Claude Admin API. In the URL for listing project tag values there's a `{project_tag_key_id}` placeholder. Do I type the tag's name there, like "department"?*

It takes the tag key's ID, not its name. `project_tag_key_id` is a string path parameter, and tag key IDs start with the prefix `tkey_`. If the text you're inserting doesn't begin with `tkey_`, it isn't a tag key ID. The ID sits between `project_tag_keys/` and `/values`:

```
GET /v1/organizations/apps/project_tag_keys/{project_tag_key_id}/values
```

This endpoint, List Project Tag Values, returns the values on that key's list. It's part of the Admin API for project tags, a beta for eligible Claude Enterprise organizations.